**Q: I assumed Resumable Messages was only on Anthropic's own API. We call Claude through the Converse API on Bedrock, so are we out of luck?**

The feature reaches well beyond the Claude API, but Converse is excluded. Resumable Messages is available in beta on:

- the Claude API
- Amazon Bedrock, except in AWS GovCloud
- Amazon Bedrock (bedrock-runtime), through InvokeModel only, and again not in AWS GovCloud
- Claude Platform on AWS
- Claude Models on Google Cloud, both Anthropic managed and Google managed
- Microsoft Foundry

To use it on bedrock-runtime, move those calls from Converse to InvokeModel. If your workload runs in AWS GovCloud, neither Amazon Bedrock option offers the feature.